A teammate opens an agent session, looks for the MCP tunnel you built, and finds nothing to select. On Claude Platform, where tunnels are in research preview, ask two questions. Was the session opened in the workspace the tunnel was created in? If not, open it there. Does the tunnel have any active certificate? If it has none, register a CA certificate. The agent MCP server picker shows only tunnels for which both answers are yes.